An operations developer watches a dashboard of agent sessions. When one goes quiet, he cannot tell whether the agent declined the task or a code repository caused a failure, so he reads logs to find out.

Managed Agents gained types for both cases in version 12.52.0 (2026-09-30) of the Anthropic C# SDK. It added a refusal stop reason and `stop_details` on session idle events, along with repository error types for session errors. His dashboard can read these to label each case.

Two later releases extended Managed Agents further. Version 12.55.0 (2026-10-09) added workflows, multiagent configuration and thread status filtering. Version 12.56.0 (2026-10-14) added `execution_identity` on agents. Choosing 12.56.0 as his upgrade target covers all three sets of additions.